A freelance art director has two days to pitch a client and usually manages only one concept in that time. She asks a colleague whether Anthropic's design tool is meant for this kind of squeeze, and whether many people actually use it.

The tool is Claude Design, and Anthropic's stated goal for it has two parts. The first is "letting you explore more directions than a deadline usually allows." The second is "making the handoff to polish or build as easy as possible." For a start, Anthropic suggests asking for three directions on a landing page and picking the one worth refining.

On adoption, Anthropic said that over one million people used Claude Design in its first week. It added that the goal was the same as before and now served many more people, and that user feedback was shaping what it builds next.